**Q: A background thread rewrites the conversation summary while the main chat loop keeps running. How does the Claude Cookbook's instant compaction example keep that shared state safe?**

It uses a lock. In the Claude Cookbook recipe "Session memory compaction," written for the Anthropic Python SDK, the `InstantCompactingChatSession` class updates its session memory (the summary that replaces the history at compaction time) from a background `threading.Thread`. That memory is shared state, so the class keeps it thread-safe with a `threading.Lock`, created in the constructor next to the other background-tracking fields:

```python
# Background update tracking
self._update_thread: threading.Thread | None = None
self.last_update_time = None
self._lock = threading.Lock()
```

The lock, `self._lock`, is what lets the background thread safely update the shared session memory.